**`loginExpiresAt` and `credential_expires_at` (Claude Code 2.1.318)**

`loginExpiresAt` and `credential_expires_at` both hold the date on which a stored claude.ai sign-in ends. Claude Code 2.1.318 added the first to the output of this command:

```bash
claude auth status
```

The second appears in the JSON results of `claude -p`. For `claude -p` text output, the release added a one-line warning on stderr that begins 10 days before the stored sign-in ends.